A writer may have a draft that needs pressure-testing, an analyst may have a dataset that does not yet make sense, and anyone may have a problem to reason through. Each of these calls for a thinking partner to talk with. Among Anthropic's products, the one that fills this role in conversation is Claude, and Claude Academy has learning material on it.